Reaching the formatting toolbar in Claude Docs, or the actions of the block that holds the cursor, takes one shortcut. Mac users can press F6, Cmd+F6, or Option+F10, and Windows users can press F6, Ctrl+F6, or Alt+F10. Going between a doc's title and its body is done with Tab or Shift+Tab, and getting out of the text altogether is done with Escape. Those two moves use identical keys on Mac and Windows.